**Flowchart or investigation: Greptile's code review before and after the Claude Agent SDK**

Greptile, a company whose AI agents review pull requests, treats code review as an investigation and not as a checklist. Anthropic's customer case study describes two versions of Greptile's orchestration layer, the part of the system that decides which tool runs next.

| | Before the Agent SDK | With the Agent SDK |
|---|---|---|
| Order of steps | Fixed by a rigid flowchart | Chosen autonomously by the agent |
| New information from a step | Could not be acted on | Can shape the next step |
| Specialized tools | Forced into a predetermined sequence | Used to follow leads |

The earlier system did not lack tools. Greptile had already built utilities for grabbing codebase context, finding semantically similar functions and retrieving git history. The limit was the sequence they were locked into. Co-founder and CEO Daksh Gupta stated the aim this way: "We wanted to build a system where Greptile could be truly multi-hop and autonomous—where every step reveals new information, and the next step can be based on that information instead of following a rigid flowchart."

In the later system, which ran on Opus 4.5 at the time of the case study, an unusual calculation or a function that differs from similar ones prompts the agent to pick its own next move. It might look at git history, trace a commit to its original pull request to read the context, or compare the code with patterns elsewhere in the repository.

One part stays fixed by design. Greptile uses the SDK's hooks to inject determinism where it matters, so that every file in a pull request gets examined. The case study calls this guarantee essential for enterprise customers who need thorough, consistent coverage.